**Checklist before sharing a business forecast**

This checklist follows the statistical-analysis skill in Anthropic's Data Analyst plugin, whose forecasting methods are aimed at business analysts rather than data scientists.

- **The trend is visible through the noise.** The skill smooths a series with a moving average such as `df['metric'].rolling(window=7, min_periods=1).mean()`. A window of 7 days fits daily data with weekly seasonality, while `window=28` smooths both weekly and monthly patterns.

- **Past growth uses a suitable formula.** Simple growth is (current - previous) / previous. CAGR is (ending / beginning) ^ (1 / years) - 1. Log growth is ln(current / previous), the formula the skill considers better for volatile series.

- **A baseline exists.** The naive forecast, tomorrow = today, fills that role.

- **The method fits the data.** Seasonal naive predicts that tomorrow matches the same day last week or year. A moving average forecast uses the trailing average. A linear trend, a line fitted to historical data, is allowed only when the trend is clearly linear.

- **The result is a range.** Claude is told to always communicate uncertainty and to avoid point estimates. The skill approves "We expect 10K-12K signups next month based on the 3-month trend" and rejects "We will get exactly 11,234 signups next month".

- **No escalation condition applies.** The skill sends the work to a data scientist in four situations: the trend is non-linear, the data has multiple seasonalities, external factors like marketing spend or holidays are in play, or forecast accuracy matters for resource allocation.